# Code review: adding a tool-call count to the Claude Code spinner

**Intent of the change:** a Claude Code mod should show its tool-call count next to the spinner, the line that animates while Claude works. A separate hook in the mod increments `calls`.

**Submitted JavaScript:**

```javascript
on('ui.render', { component: 'Spinner' }, async ($, e) => {
  const { Text } = $.ui.resolve(e)
  return Text({ children: ['Claude has made ' + calls + ' tool calls'] })
})
```

**Comment 1: this replaces the spinner.** A `ui.render` hook that returns its own element tree without calling `next` draws in the site's place. While Claude works, the user sees `Claude has made 2 tool calls`, and Claude Code's spinner doesn't show. The code is valid for a full replacement, but the intent was to add a count.

**Comment 2: change a prop.** To preserve Claude Code's drawing and alter one detail, call `next` with a copy of the event whose `props` differ. The `suffix` prop is the text after the spinner's word, so the animation and the word both remain.

**Comment 3: handle zero.** Before any tool runs there is nothing to report. Returning `next(e)` unchanged leaves the site as Claude Code draws it, which shows `Thinking…`.

**Suggested revision:**

```javascript
on('ui.render', { component: 'Spinner' }, async ($, e, next) => {
  if (calls === 0) return next(e)
  return next({ ...e, props: { ...e.props, suffix: ' · tool calls: ' + calls + '…' } })
})
```

After two calls, the line reads `Thinking · tool calls: 2…`.

**Comment 4: confirm the site.** `Spinner` is one of six status-line sites a mod can redraw. `ToolProgress` is the live progress line of a running tool, `TurnDuration` is the line ending a turn, `InfoNotice` covers status lines below the logo, `SessionMode` covers the footer's mode labels, and `PromptHint` is the hint below the prompt.